**Q: Product descriptions from my Claude batch ended up attached to the wrong products. Is this a bug?**

More likely your code matched results by position. The Message Batches API doesn't guarantee that results come back in the order the requests were submitted, so the fifth result may not belong to the fifth product.

Match on `custom_id` instead. It is the identifier you assign to each request in the batch, and every request needs a unique one. A meaningful value makes the join simple: with a `custom_id` such as `product-4817`, you can route each generated description straight to its catalog record, whatever order the results arrive in.